**Does the Activity Feed list every plugin download?**

*I assumed each archive download via the Claude Enterprise Plugins API leaves a feed entry. I pulled one of our organization's plugins and found nothing. Did I miss a setting?*

The assumption is what's off. The Compliance API Activity Feed does not record downloads of an organization-owned plugin's archive, so an empty result is expected in your case.

Member-owned plugins are different, but only partly. Downloading one of their archives can be recorded as a `claude_plugin_archive_accessed` event. However, `GET /v1/organizations/plugins/{plugin_id}/versions/{version}/content` delivers the files even when the feed records nothing. A missing event therefore does not show that no download took place, and the feed should not be used as a full list of archive downloads.